Someone who has turned on skills or plugins in a claude.ai account and then opens a terminal can find them there as well, as long as the terminal session uses that same account to sign in. The product doing this is Claude Code, in its command-line (CLI) form, which syncs enabled items from claude.ai. Anthropic's claude.com changelog covers the feature under the title "Your claude.ai skills and plugins come with you to Claude Code."